**Q: I've been poking through the Anthropic Terraform provider, and it looks like the permission policy on the edit tool of a Bedrock agent has just three options with nothing inside them. Am I reading that right?**

Yes. For the `anthropic_beta_bedrock_agent` data source, which retrieves a Managed Agents agent on Amazon Bedrock, the `permission_policy` (the permission policy for tool execution) of the `edit` config contains three read-only nested attributes: `always_allow`, `always_ask` and `auto`. The generated schema gives each of them a nested-schema heading but lists no fields under it. That three-attribute layout repeats for the `glob`, `grep` and `read` configs in `tools.agent_toolset_20260401.configs`, so a path such as `tools.agent_toolset_20260401.configs.grep.permission_policy.always_ask` ends with no further fields. The provider is public beta software, and breaking changes may occur.